**Claude Managed Agents and the Claude Agent SDK at AirOps**

Claude Managed Agents and the Claude Agent SDK are the two tools that AirOps credited for its pace of development. In the description of its Code w/ Claude 2026 session, the company said that they "let us iterate fast enough to hit that bar," referring to the enterprise quality bar that its agents had to clear in content marketing. AirOps Next, which covers Quill, Playbooks and Inbox, was built on both.